**The storage layer and preserved thinking**

Most conversations on the Claude API outlive the process that started them, so the storage layer decides what the API sees on the next turn. This matters on models with preserved thinking (Claude Fable 5.2, Claude Mythos 5.2, Claude Fable 5.1, Claude Mythos 5.1, Opus 5.5+, Sonnet 5.5+ and Claude Haiku 5.5). There, the `signature` on each `thinking` block records the `system` prompt, the set of `tools` and the messages that preceded it, and the API requires a match when the block is sent back.

An audit of the storage layer asks four questions.

*What is replayed?* A harness can resend the wire JSON that it stored, or it can rebuild messages from database rows or ORM objects. The rebuild is where edits to already-sent messages hide, because a round trip through the app's own types can be lossy.

*What is skipped on write?* Serializers often discard things that look empty. The `thinking` text of a block is empty by default, and the reasoning travels in the `signature`, so skipping such a block amounts to filtering thinking blocks.

*What is regenerated on load?* The system prompt and the opening message may be rendered afresh after a restart, a resume, a deploy or the release of a new template version. Any of the four can change an ongoing conversation without anyone intending it.

*Whose history is it?* A block is tied to the conversation that produced it. If session keys are shared, or several users are multiplexed together, a block from one conversation may be replayed under another.

An edit to an earlier turn invalidates every thinking block after it: the reasoning is lost (`drop_block`) or the request fails (`error`).